Two jobs were underway when a robotics team's test assistant shut down: one had just finished, the other was midway. Marking both as failed would throw away a real outcome.

The cleanup function `end_running_calls()` in Anthropic's Python async tool loop tutorial for the Claude Messages API separates the cases. It begins with `take_finished(0)`, which collects final results that the loop never sent. Each call still in `running` then gets a `failed` result, prefixed with its package name from `packages`:

```python
unsent = take_finished(0)
stopped_text = (
    "This tool call was stopped before it finished. Its outcome is unknown."
)
for tool_use_id in running:
    unsent.append(
        {
            "type": "tool_result",
            "tool_use_id": tool_use_id,
            "content": f"{packages[tool_use_id]}: {stopped_text}",
            "status": "failed",
        }
    )
```

The finished job keeps its true result, and the interrupted one is recorded as having an unknown outcome.